**Why flagging standard Claude Opus 5.5 as fast breaks agents on Foundry**

Marking the regular `claude-opus-5-5` model with `fast_supported` looks like a way to get fast mode, but on one self-hosted Claude Managed Agents provider it causes each turn to fail for any agent asking for fast mode. That provider serves fast mode as a distinct model, which runs every request in fast mode and costs more than the standard price. The provider is `foundry`, meaning Microsoft Foundry.